**Q: We turned on Claude's Code Review for a bunch of GitHub repos last month, and my manager keeps asking what it's costing us and which repos have the pricey reviews. Where can I look?**

Code Review for Claude Code (Team and Enterprise plans) shows spend in two places. The first is the weekly cost chart in the Code Review analytics dashboard at https://claude.ai/analytics/code-review, which tracks weekly spend on Code Review. The second is the per-repo average cost column in admin settings, where the repositories table lists the average cost per review for each repository based on recent activity.

Use the weekly chart to answer the question about overall cost, and the per-repo column to compare repositories.